**Q: Can Claude Code hooks gate model switches and the shell commands that skills run when they load? Do both support approving as well as refusing?**

Both can be gated, with different reach. `PreModelSwitch` runs before a requested model switch and takes `permissionDecision` (allow, deny, or ask) plus `permissionDecisionReason` in `hookSpecificOutput`. A top-level `decision: "block"` also cancels the switch.

```json
{
  "hookSpecificOutput": {
    "hookEventName": "PreModelSwitch",
    "permissionDecision": "deny",
    "permissionDecisionReason": "Model switches are paused for this session"
  }
}
```

`PreSkillShellCommand` runs before a shell command in a loading skill. It accepts `permissionDecision` and `permissionDecisionReason` in `hookSpecificOutput`, or the top-level `decision`, but this hook can only block.